**I'm new to multi-org setups. Does every event at the parent level trickle down to linked orgs in the Compliance API Activity Feed?**

No, the set is small. The Activity Feed gives linked organizations their own copy of an activity for just three categories: sign-ins and sign-outs, failed sign-ins, and security setting changes. Any other activity type is not copied.

For the first category, four types qualify:

- `sso_login_succeeded`
- `magic_link_login_succeeded`
- `social_login_succeeded`
- `user_logged_out`

These go to the linked organizations that the member belongs to. Suppose a member is part of two of your five linked organizations and signs in with SSO: those two organizations each get a copy of `sso_login_succeeded`, and the other three get nothing for that sign-in.